**Design note: idle states that a Managed Agents supervisor must not misread**

A service that supervises Claude Managed Agents sessions reads `session.status_idle` events and decides whether to wait, intervene or clean up. Three situations need rules of their own.

*Paused at the spend cap.* A stop reason of `budget_reached` means the session hit its budget and paused without terminating. Sending events cannot resume it; only raising, otherwise changing, or removing the session's `budget` does. The supervisor breaks from the stream and marks the session done unless a budget update is intended. It should keep the `session.usage` event it just received, because the final cost is reported in that event, which comes directly before the `budget_reached` idle.

*Stuck on a self-hosted worker.* In a self-hosted sandbox, a `requires_action` idle may have no matching request: no `agent.tool_use` or `agent.mcp_tool_use` awaiting an `ask` decision, and no `agent.custom_tool_use` to answer. That combination shows the worker failed the work item it had claimed. The common culprit is a memory-store mount error, recorded only in the worker host's logs. Waiting longer is the wrong policy. The supervisor reports the condition, someone fixes the host, and a `user.interrupt` event puts the work back in the queue.

*Idle with a workflow run open.* Cleanup logic cannot rely on an `idle` status while a workflow run remains open. Archive and delete might each be rejected with a 400, and a successful archive brings the run to an end. The supervisor holds off until all runs have ended, or first asks the agent to stop them.